A business journalist wants to know how a program would tackle a question like "which of two rivals grew faster?" when each company's numbers sit in a different filing. Before adopting a tool, he would like to see the intermediate steps.

LlamaIndex's `SubQuestionQueryEngine` shows them in the log of a Claude Cookbook recipe published March 1, 2024, whose Python code sets Claude Opus 5.5 as the LLM. The query "Compare revenue growth of Uber and Lyft from 2020 to 2021" generated 4 sub-questions, each tagged with the tool (a named query engine over one 10-K filing) that received it:

```
[uber_10k] Q: What was Uber's revenue in 2020?
[uber_10k] Q: What was Uber's revenue in 2021?
[lyft_10k] Q: What was Lyft's revenue in 2020?
[lyft_10k] Q: What was Lyft's revenue in 2021?
```

Each was answered separately; for example, `uber_10k` reported $17,455 million for 2021.